**Questions and answers: streams, I/O and platform hosts in the Anthropic C# SDK**

These answers come from CLAUDE.md, the contributor guide in the anthropics/anthropic-sdk-csharp repository.

*Why does a streamed tool call begin with empty input?*
That is how `tool_use`, `server_tool_use` and `mcp_tool_use` blocks start: with `input: {}`. The actual JSON is streamed afterwards in `input_json_delta` fragments. SDK code has to fold them back into the block and allow for truncation when the stream stops early.

*How does code know which block an event belongs to?*
By the event's `Index`. Per-block state is keyed and flushed on that value, not on "everything accumulated so far".

*Can usage from `message_delta` just replace the earlier numbers?*
Not when it is null. The cumulative usage fields on `message_delta` are nullable and should not overwrite `message_start` values with null.

*Is it safe to wrap a response in `using`?*
Not if the returned object still depends on it. The warning covers a `CancellationTokenSource`, a stream and an `HttpResponseMessage` alike.

*What should a read assume?*
It may return fewer bytes than requested. Reads stay async and take the caller's `CancellationToken`, and library `await`s use `.ConfigureAwait(false)`. The only console output is the existing user-facing warnings on `Console.Error`.

*Does a first-party API key from the environment go to Bedrock or Vertex?*
No. The Bedrock, Vertex, Foundry, AWS and Google Cloud clients null out the base client's environment-resolved `ApiKey` and `AuthToken` so they never reach a third-party host. Those clients also preserve scheme, host and port (`Uri.Authority`) in rewritten URLs, apply the timeout, retries and headers in `ClientOptions` instead of `HttpClient` defaults, and follow the provider's header and scheme casing. Any new platform client needs all four behaviours.